**`Ctrl+R` and pasted content in Claude Code**

`Ctrl+R`, Claude Code's reverse search through command history, can locate an earlier prompt by something long that was pasted into it, such as an error log. Press `Ctrl+R` and type a word from the paste to find the prompt that contained it. Searching by pasted content in this way requires Claude Code v2.1.314 or later.